One bright accent color on the key insight, with all other elements in grey, is a technique for highlighting a chart's story. It sits beside a broader rule that color has a job, which is encoding data, and should never serve as decoration. Both instructions come from the design principles of the data-visualization skill, included in the Data Analyst plugin in Anthropic's anthropics/knowledge-work-plugins repository.